**Q: Of the three MCP features being deprecated, which one carries the most security risk, and why?**

Sampling. SEP-2577 (created 2026-04-14), which deprecates Roots, Sampling and Logging in the Model Context Protocol, calls Sampling the most security-sensitive of the three. The feature, exposed as `sampling/createMessage`, allows a server to request LLM completions through the client. That ability creates attack surface for two threats the proposal names: prompt injection and data exfiltration. Removing Sampling reduces this risk. During the deprecation period the feature keeps working identically, so the reduction is tied to its removal and not to the deprecation label.